# How to check an scVI integration and then test for differential expression

These steps follow the scRNA-seq integration reference of the scvi-tools skill, part of Anthropic's bio-research plugin. They assume an AnnData object `adata` with `batch` and `cell_type` columns, a trained scVI model called `model`, and three stored embeddings: `X_pca` from before integration, `X_scVI` from the unsupervised model, and `X_scANVI` from the semi-supervised model that uses cell type labels.

**1. Score the embeddings.** Install the benchmarking package with `pip install scib-metrics` and run it on all three.

```python
from scib_metrics.benchmark import Benchmarker

bm = Benchmarker(
    adata,
    batch_key="batch",
    label_key="cell_type",
    embedding_obsm_keys=["X_pca", "X_scVI", "X_scANVI"]
)

bm.benchmark()
bm.plot_results_table()
```

**2. Fix correction that is too weak or too strong.** When batches do not mix, the reference names too few shared genes as the cause, so use more highly variable genes and check gene overlap. Over-correction means biological variation has been removed, and its remedy is scANVI with labels.

**3. Compare two groups.** The reference states that scVI's differential expression accounts for batch effects. Its example contrasts T cells with B cells.

```python
de_results = model.differential_expression(
    groupby="cell_type",
    group1="T cells",
    group2="B cells"
)
```

**4. Keep the significant genes.** A row must meet two conditions: `is_de_fdr_0.05` is True, and the absolute value of `lfc_mean` exceeds 1.

```python
de_sig = de_results[
    (de_results["is_de_fdr_0.05"] == True) &
    (abs(de_results["lfc_mean"]) > 1)
]
```